To control which of Claude's browser or desktop calls get carried out, you can have them screened before they reach the driver that operates the browser or desktop. A URL policy screens `navigate` calls, and an approval callback is another available check. The driver receives just the calls that clear what you configured. This screening is part of the beta browser and computer toolsets in Anthropic's Python and TypeScript SDKs.